**We rewrite Claude's web fetch summaries and blend them with our editors' copy before publishing. Does the usual advice on showing citations still apply?**

Your case is treated separately. The plain rule is for unmodified output: when you display API outputs from the web fetch tool directly to end users, include citations to the original source. When you modify the outputs first, which includes reprocessing them or combining them with your own material as you do, display citations as appropriate based on consultation with your legal team.

To have citation data available in either case, set `"citations": {"enabled": true}` on the web fetch tool in your Messages API request, because web fetch leaves citations disabled by default.